**Keeping the list of connected services on the machine**

Tool names and MCP server names would show which services a Claude Code user has connected, so withholding them keeps that list on the user's machine. Code and conversation content are withheld as well. The model receives just three things in a small summary: project names, aggregate counts and the name found in `git config`. These are the limits on what the Receipts plugin for Claude Code sends when it creates an impact report.